**Why Claude Tag refuses a Google call that IAM permits**

A request from Claude to a Google endpoint that creates or hands out credentials can be stopped by Agent Proxy before Google sees it, even when IAM grants permission and even over gRPC. Admins should still keep IAM grants to least privilege, because this protection is only best effort. It comes from a default-on setting of Claude Tag's federated Google Cloud identities, named **Block requests that mint new credentials**.